**Blast Radius: scope and queueing**

Blast Radius is a mod for Claude Code that pauses risky commands until the user picks Proceed or Cancel. It watches only the Bash tool, so file edits and calls to other tools aren't held. It also holds one command at a time. A second risky call, for example one made by a subagent, waits until the first has been answered.